**`sessionStore` / `session_store` (Claude Agent SDK)**

`sessionStore` in TypeScript and `session_store` in Python name the Claude Agent SDK option that configures external session persistence. It is part of the SDK's session storage feature and is an optional field of the options object. Other session options cover different jobs: `resume` continues a stored session, and `forkSession` / `fork_session` branches one.